The Eulerian Marketing Platform MCP connects Claude to a Eulerian Technologies account, and its Attribution area covers five kinds of analysis. According to the Claude marketplace listing, these are multi-touch attribution models, marketing mix modeling (MMM) with saturation curves, incrementality testing, view-augmented attribution, and full customer journey analysis. Claude can also manage media categories and the configurations of real-time attribution models.